If a Claude Managed Agents (beta) agent's job does not involve the web, its two web tools, fetch and search, should stay off. A Rust program disables them one at a time on the agent toolset (`BetaManagedAgentsAgentToolset20260401Params`) by chaining these calls:

```rust
.add_config(BetaManagedAgentsWebFetchToolConfigParams::new().enabled(false))
.add_config(BetaManagedAgentsWebSearchToolConfigParams::new().enabled(false))
```

Fetch is controlled by the Anthropic Rust SDK type `BetaManagedAgentsWebFetchToolConfigParams`, and search by `BetaManagedAgentsWebSearchToolConfigParams`.